**Q: Before I kick off a big Claude Code plugin eval suite, how do I estimate the number of model calls?**

Multiply cases by runs, then double it. `claude plugin eval` makes roughly cases × runs agent runs with your plugin loaded and the same number again for the no-plugin baseline, which repeats the case without the plugin. At the default of three runs, a single case means six agent runs, and ten cases mean roughly sixty. Judge calls come on top: each grader of type `llm` or `baseline` adds three short judge calls per run. All of these are real model calls that count against your plan's usage limits or your API bill.